**Why does `helm upgrade` fail when all my servers are ready?**

*I restored a database backup for self-hosted Claude Managed Agents on Kubernetes. The servers come up fine, yet Helm reports a failure. How can both be true?*

Helm's work isn't finished when the servers become ready. After they start, a Job compares each environment's key with the database. If an environment key was created after you took the backup, the restored database has no record of it, and the Job fails.

To confirm, rerun `helm upgrade` and read the log of the Job `$server-environment-<environment-name>` while Helm waits, where `$server` is your server Deployment's name. The line `Secret {namespace}/{name} records key {key}` confirms the cause. Delete that Secret and upgrade again to get a new environment key.